**Q: What happens if my middleware throws? Does the Anthropic PHP SDK wrap the exception, swallow it, or retry?**

Normally it does none of those: the exception arrives at your calling code exactly as thrown. Two types get special handling in the Anthropic PHP SDK:

1. **`ClientExceptionInterface`**, from PSR-18, the HTTP client standard the SDK uses. It is treated as a connection error, and your code sees it as `APIConnectionException`.
2. **`Anthropic\Core\Exceptions\RetryableException`**. The SDK responds by retrying the attempt. After the retries run out, that same exception is thrown to you without modification.

The second type gives a middleware a way to request another attempt from the SDK's own retry loop.